**Q: Need a working schema for a TODO finder on the Claude Agent SDK, Python. Nested list plus a count. What does it look like?**

The SDK's TODO tracking example uses a top-level object with two required keys, the `todos` array and the number `total_count`:

```python
todo_schema = {
    "type": "object",
    "properties": {
        "todos": {
            "type": "array",
            "items": {
                "type": "object",
                "properties": {
                    "text": {"type": "string"},
                    "file": {"type": "string"},
                    "line": {"type": "number"},
                    "author": {"type": "string"},
                    "date": {"type": "string"},
                },
                "required": ["text", "file", "line"],
            },
        },
        "total_count": {"type": "number"},
    },
    "required": ["todos", "total_count"],
}
```

Each item has five properties. `line` is a number, while `text`, `file`, `author` and `date` are strings. Only `text`, `file` and `line` are mandatory per item, since git blame data might be unavailable for some files. Pass the schema to `ClaudeAgentOptions` as `output_format={"type": "json_schema", "schema": todo_schema}`. The TypeScript version has the same structure.